**We wired payment for our Claude API invoice, but it came in a few cents under. It still says past due for the whole thing. Shouldn't most of it be credited?**

No, partial amounts aren't applied. When you pay a Claude API invoice by bank transfer, the payment must match the invoice amount exactly. A transfer that's short by even a few cents won't be applied, and the invoice stays past due until the remaining amount arrives. To resolve it, send the missing cents so that Anthropic receives the full amount. After that, the invoice is marked paid automatically, which can take around five business days to process.